The pitch-deck skill's content mapping reference, in Anthropic's anthropics/financial-services repository, lists five common transformations for data whose format doesn't match a pitch deck template. Individual figures become a range, using the minimum and maximum from the sources. A detailed breakdown becomes a summary category. Annual figures become a CAGR calculated from the endpoints. Absolute values become percentages by calculating share, and multiple sources become a consensus by applying a methodology.